**Q: Who actually runs an MCP spec release, and how do they get the job?**

Two release managers do, a primary and a secondary, for every Model Context Protocol (MCP) specification release. That arrangement comes from SEP-3398, Release Cycle Updates, a Process proposal created on 2026-09-17 and accepted on 2026-10-14. Candidates must be Maintainers, and they put themselves forward by self-nomination. The Core Maintainers then vote, and a candidate is selected only with affirmative votes from more than half of all eligible Core Maintainers. The threshold is measured against everyone eligible to vote, so it is a majority of the whole eligible group.